**I've built my tool dictionary and my image message separately. How does the Cookbook's vision example send them to Claude together?**

They travel in a single `client.messages.create` call through the Anthropic Python SDK. In the Claude Cookbook's "Using vision with tools" recipe, `message_list` holds the user message with the nutrition label image and prompt, and `nutrition_tool` is the custom `print_nutrition_info` definition:

```python
from anthropic import Anthropic

client = Anthropic()
MODEL_NAME = "claude-opus-5-5"

response = client.messages.create(
    model=MODEL_NAME, max_tokens=4096, messages=message_list, tools=[nutrition_tool]
)
```

The image message is passed as `messages`, and the tool goes into `tools`, which takes a list, so the single tool is wrapped in brackets. The recipe sets `max_tokens` to 4096 and uses `claude-opus-5-5` as the model.